`_request_id` is a property on every response object in the Anthropic Python SDK for the Claude API. The SDK fills it from the `request-id` HTTP header of the response. Log this value when you report a failure to Anthropic.

```python
import anthropic

client = anthropic.Anthropic()
message = client.messages.create(
    model="claude-opus-5-6",
    max_tokens=1024,
    messages=[{"role": "user", "content": "Hello"}],
)
print(message._request_id)  # req_018EeWyXxfu5pfWkrYcMdjWG
```